Executables in a plugin distributed through **Organization settings** on claude.ai need a location other than a top-level `bin/` directory, since that directory gets the plugin rejected by default. Move them to another directory, for instance `scripts/`. Wherever the plugin's skills, hooks, or MCP server configs refer to one of those executables, write the reference as `${CLAUDE_PLUGIN_ROOT}/scripts/<name>`, with `<name>` replaced by the executable's name.